Five policy labels are listed on a flagged case at a customer-survey writing service, which offers Claude through Amazon Bedrock. The reviewer agrees that misuse occurred but can confirm only two of the labels. The developer's script was about to copy all five into the reply.

The file is a Safety Case from Enterprise Frontier Safeguards (EFS): a list of transcripts that automated review flagged as possible misuse. For a confirmed violation, the response sets `determination` to `violation`. Its `policy_categories` array takes only the Case's own categories that the reviewer confirmed, with a maximum of four, so two go in here. When none of them fits, the category to use is `other`.

The response keeps to `schema_version`, `case_id`, `submitted_at`, `determination`, `policy_categories` and `verdicts`, and is saved as `review-responses/CASE_ID.json` within 7 calendar days of the Case's arrival.